Mode 2 of the renewal-tracker skill (commercial-legal plugin, Anthropic's claude-for-legal repository) reports upcoming deadlines over a default window of the next 90 days. It measures days until cancel-by as `cancel_by_effective - today`, where `cancel_by_effective` is the last business day on which a cancellation notice is effective. The results go into three urgency bands: red for 0–13 days, including today, orange for 14–44 days, and yellow for 45–89 days. Deadlines 90 or more days away lie outside the default window and are included only if the user passed `--horizon` beyond 90.